**Q: I want a pass/fail script for vaults that might hold our Claude key. What values count as a pass?**

For a Claude customer-managed encryption key (CMEK), query the Azure Key Vault first:

```bash
az keyvault show --name <your-vault-name> \
  --query "{sku:properties.sku.name, rbac:properties.enableRbacAuthorization, purge:properties.enablePurgeProtection, pub:properties.publicNetworkAccess, net:properties.networkAcls.defaultAction, ipRules:properties.networkAcls.ipRules, uri:properties.vaultUri, tenantId:properties.tenantId}"
```

A passing vault returns:

- `rbac`: `true`
- `purge`: `true` (purge protection can't be turned off once it's on)
- `pub`: `"Enabled"`, since private endpoints aren't supported
- `net`: `"Allow"`, or `"Deny"` with Anthropic's outbound IP addresses in `ipRules`
- `sku`: `"premium"` if the key will be AES, because `"standard"` supports only software-protected RSA keys

Have the script print `uri` (the vault URI) and `tenantId` too, and copy both values.